Anyone weighing a Claude login for a production launch should know that the software is prerelease and might not suit that use. Behavior, parameters and endpoints are all subject to change for now. Two sets of terms govern it: the Service Specific Terms and your agreement with Anthropic, such as the Commercial Terms of Service. These conditions apply because Sign in with Claude on Claude Platform is a Beta Service.